**Handoff note: making the test agent conversational**

Priya, here is the background for the chat ticket.

The agent is our copy of the sample Python loop for async tools on the Claude Messages API. When Claude calls `run_tests`, we reply right away with a `"running"` result and send the outcome minutes later. The conversation has exactly one message from the user, written at startup:

```python
messages: list[MessageParam] = [{"role": "user", "content": "Run the tests of the api package and tell me what failed."}]
```

That single message explains the design of `add_results`, the function that adds tool results to `messages`. It rebuilds the last message and expects to find only results there, so it isn't ready for user text appended to that message.

The change has two parts. First, store what the user types apart from the results, and make `add_results` the builder of every `user` message, placing the results first and the text after them. Second, let a new user message interrupt waiting. The loop waits in two places: while it holds a `wait` call (Claude called the wait tool and we haven't answered yet), and after Claude ends its turn with a call still running. Both need the interruption.

A point about output, since people will now be reading replies live. The loop prints only `text` blocks, so any text that comes back as a `thinking` block is not shown. Storage must stay as it is: each response's whole `content` goes into `messages`, because a response can have thinking blocks.